So that Slack tokens don't have to be retyped on each restart, the Claude Cookbook's Python data analyst bot for Claude Managed Agents asks for any missing one and writes it to `.env`. Adding the values to `.env` beforehand skips the prompt, and the file must stay out of version control. Two tokens are needed: an `xoxb-...` Bot User OAuth Token from the OAuth & Permissions page, and an `xapp-...` App-Level Token with the `connections:write` scope from Basic Information → App-Level Tokens. The variables that the code checks are `SLACK_BOT_TOKEN` and `SLACK_APP_TOKEN`.